**Q: How do I tell whether my Claude app is a good fit for routing? How many categories is reasonable?**

A routing workflow categorizes user input and then sends it to a specialized pipeline. It works best under these conditions:

- Your application handles distinctly different types of requests.
- Those request types need different processing approaches.
- You want to optimize for quality over simplicity.
- You can clearly define 3-10 meaningful categories.

A video script generator with six genres (Entertainment, Educational, Comedy, Personal vlog, Reviews and Storytelling) fits well. The count falls within the 3-10 range, and each genre needs its own tone and approach. Check your own application against all four conditions before building.